**Test plan: branches to cover in a manual Claude tool loop written in Go**

A manual loop built on the Claude Go SDK sends a request, reads `resp.StopReason`, and decides whether to resend, run tools or quit. The control flow under test, executed after the response has been appended to `messages`, is:

```go
if resp.StopReason == anthropic.StopReasonPauseTurn {
    pauses++
    if pauses > 5 {
        log.Fatal("turn still paused after 5 resumes")
    }
    continue
}
pauses = 0

if resp.StopReason != anthropic.StopReasonToolUse {
    break
}
// ... fill toolResults, a []anthropic.ContentBlockParamUnion ...
if len(toolResults) == 0 {
    break
}
messages = append(messages, anthropic.NewUserMessage(toolResults...))
```

`pause_turn` signals that a server-side tool hit its iteration limit. `tool_use` signals that the application should run tools.

| # | Simulated responses | Expected behavior |
|---|---|---|
| 1 | `tool_use` with three tool calls | Exactly one user message is added, carrying three results. |
| 2 | `tool_use` with no tool call | The loop ends and no empty user message is sent. |
| 3 | A tool call block under a stop reason other than `tool_use` or `pause_turn` | No tool runs and the loop ends. |
| 4 | One `pause_turn` | The request is sent again with the paused assistant response in the history. |
| 5 | Six `pause_turn` responses in a row | Five resumes go out, then the program fails. |
| 6 | Four pauses, a `tool_use` with a call, four more pauses | No failure occurs, because the unpaused response reset the counter. |

Case 3 protects against executing a truncated call, since any stop other than `tool_use` can cut a tool call off. Case 2 is rare in live traffic, so a simulated response is the practical way to exercise it. Case 6 confirms that this loop's limit of 5 counts consecutive resumes and not the total.